**Message threads and `cache_control`**

Message threads, the Claude API beta (`message-threads-2026-08-12`) that stores a conversation on the server, do not turn on prompt caching. Caching, which saves the model from reprocessing an unchanged prefix, still has to be requested with `cache_control`. Keep that field on every request in the thread, including the ones that continue it. The top-level form, `{"type": "ephemeral"}`, works for this, as in the Python continuing request below.

```python
request = {
    "cache_control": {"type": "ephemeral"},
    "messages": [new_message],
    "thread": {"type": "continue", "previous_message_id": previous.id},
}
```